A retired systems programmer expects to send patches to the Anthropic SDK for Rust for some time, and he has two questions: whether the terms he accepts today reach his later work, and what he is promised in exchange. The project's Individual Contributor License Agreement v2.2 answers both. Its terms apply to his Contributions "present and future" that he submits to Anthropic, PBC, so later patches fall under the same terms as the first. In return, Anthropic, PBC shall not use his Contributions in a way that is contrary to the public benefit or inconsistent with its bylaws. The bylaws that count are the ones in effect at the time of the Contribution.